**Review: a sharing plan for a Claude artifact on an Enterprise plan**

*Proposed plan:* invite a contractor by email (beta) as Editor, a client as Commenter, and a colleague from another organization under the same parent organization as Viewer.

**Are the levels right?** Viewer opens the artifact, reads comments, and can export most docs as Word, PDF, Markdown, HTML, or plain text, even when invited from outside. Commenter also adds comments and downloads files the artifact offers. Editor also makes changes.

**Contractor as Editor.** On Team and Enterprise, anyone who can edit an artifact can invite people, and outside editors are included. The artifact's owner is notified when another person sends an invitation or alters an invitee's access. The contractor can't delete the artifact and can upload only images and videos. Parts of the artifact that use Claude or your connectors won't work for them. Docs differ, because people invited to a doc can ask their own Claude to work on it.

**Client as Commenter.** The plan needs feedback, so confirm that the artifact isn't a sheet and isn't also set to "Anyone with the link." Invited people can't comment in either case. Invited Commenters and Editors can't mention anyone and receive no email notifications about comments. Only an Editor in a doc can ask Claude in a comment.

**Colleague as Viewer.** The lowest level doesn't prevent copying. A colleague invited from another organization under your parent can duplicate most artifacts into their own organization at any access level, and the copy remains after access is removed. This colleague is treated as an outside invitee and counts toward the limit of 50 per artifact.